A 100x improvement in time-to-value is the figure that Anthropic's guide "Building Effective AI Agents" attached to one case in which complex security operations of many steps were reduced to single-agent operations. The agents involved were built with Claude and deal with workflow logic dynamically while a workflow is executing. The company behind them was Tines, which provides security and IT teams with a platform for workflow orchestration and automation.